Streamed thinking summaries on the Claude API, requested with `display: "summarized"` in the `thinking` parameter, don't flow continuously, and three kinds of silence are normal. First, the thinking block is optional: Claude can skip thinking, and the stream then begins with text. Second, thinking can come in large chunks with pauses between them. Third, on Claude Opus 5.6 and Claude Sonnet 5.6 the summary arrives only after the reasoning has ended.